With `type` set to `agent_with_overrides`, the `agent` object on Managed Agents (beta) session create references a saved agent by `id` and adjusts it for that session only. `version` is optional. The fields that can be overridden are `model`, `system`, `tools`, `mcp_servers` and `skills`, and each is optional. A `model` override does not carry over the agent's `effort`, so without its own `effort` the session uses that model's default level.

```python
agent={
    "type": "agent_with_overrides",
    "id": "agent_abc123",
    "system": "Summarize each result in three bullet points.",
}
```